A newsletter editor who covers workplace software is building a timeline of releases. She remembers reading that Claude could take spoken requests for real work, like a slide deck, and she needs the date and release status before she publishes.

The entry she wants is in Anthropic's Claude changelog. It is dated December 11, 2026, and titled "Give Claude tasks in voice mode." Voice mode is the feature for talking with Claude aloud in a chat. The entry is labeled Beta, so her timeline should describe the capability as a beta release. The changelog files it under the product Claude and the feature Voice, with Individual and Team as the account types. Its summary says that users in voice mode can now ask Claude to make or update documents, presentations and spreadsheets, and keep talking while it works.